**We're not on Enterprise. Could I still script a review of our Claude Tag settings? And if we upgrade, what credentials would the script use?**

Not without Enterprise. The Claude Tag API is in beta and is open to Claude Enterprise organizations only. Its beta header is `experimental-claude-tag-2026-10-21`.

Once you're a Claude Enterprise organization, the script authenticates with an Enterprise Admin API key. With the Python SDK, put that key in the `ANTHROPIC_API_KEY` environment variable and create the client with `anthropic.Anthropic()`. For scopes, an audit of Claude Tag settings requires `read:claude_tag` and nothing more, so there's no reason to request additional scopes for that job.